**Parsing the reply from a profile listing**

Aiko is connecting a logistics company's back-office system to the Claude API. Her parser assumes that a request for the organization's user profiles returns a bare JSON array, and it crashes on the first real response.

The beta List User Profiles endpoint, `GET /v1/user_profiles`, returns an object with two fields. `data` is an array of `BetaUserProfile` objects, the user profiles on the current page. `next_page` is a cursor string for the next page, or `null` when there are no more results. A shortened response looks like this:

```json
{
  "data": [
    {
      "id": "uprof_011CZkZCu8hGbp5mYRQgUmz9",
      "name": "Example User",
      "type": "user_profile"
    }
  ],
  "next_page": "page_MjAyNS0wNS0xNFQwMDowMDowMFo="
}
```

Aiko rewrites the parser to iterate over `data` and declares `next_page` as nullable. When it holds a string, she sends it as the `page` query parameter to get the following page.